# What a host needs for Claude Desktop SSH remote sessions

An SSH remote session in Claude Desktop does its work on another machine, called the host. Claude Desktop runs two programs there: a remote server and the Claude Code engine. Both depend on the host's operating system, libraries, and storage, so an administrator should check each host before users connect to it.

The platform comes first. Linux and macOS hosts are supported on x86_64 or arm64, and Windows hosts on x64 or arm64. Claude Code's own system requirements apply as well. The host needs a POSIX shell, or PowerShell if it runs Windows. Git features need `git` on the path.

On Linux, the C library must be either glibc 2.17 or later, or musl. This command, run on the host, shows what is installed:

```
ldd --version
```

Storage has two conditions. The home directory needs about 1 GB of disk space, and the SSH user must be able both to write to that space and to run programs from it. A home directory on a `noexec` mount fails the second condition. Such a mount works only on a Linux host where the administrator has preinstalled the programs.

The memory requirement depends on the app version. With Claude Desktop 18.57950.2 or later, a Linux or macOS host needs a stack limit of at least 540 KB. Linux hosts with memory limits have further points to check.